Under "This repository's own rules", the REVIEW.md of anthropics/anthropic-sdk-ruby (the Anthropic SDK for Ruby) addresses Ruby pattern matching. A `case … in` on an event, content block or other API value is reported as Important when it has no `else` or catch-all arm that lets the value through. The stated reason is that an unmatched value raises `NoMatchingPatternError`.